A 36% share of users picked Claude, which was higher than the share for any external LLM (large language model) integrated with the company's speech-language foundation model. Completed AI voice conversations came to over 2 million minutes. Both numbers appear among the key impact metrics that Anthropic published in its case study of Hume AI, the voice AI company.